Amara knows what small feature she wants to add and has never submitted work to this project. She would like the steps in order, from the first command to getting a maintainer's attention.

The pull request process for Claude Code Base Action has six steps. She creates a new branch from `main`, makes and commits her changes, runs the tests and formatting checks, and pushes the branch to open a pull request. The contributing guide's example commands cover those four steps:

```bash
git checkout -b feature/your-feature-name
git add .
git commit -m "feat: add new feature"
bun test
bun run typecheck
bun run format:check
git push origin feature/your-feature-name
```

The branch name and the message "feat: add new feature" are examples for her to adapt. Once the pull request exists, Amara ensures that all CI checks pass, and the last step is to request review from maintainers.